A new operations analyst, Tomás, has just installed a tool that searches across his company's apps. He wonders how it can tell whether his team's mailbox is hooked up, since he never typed in a list of connected apps.

In Anthropic's Enterprise Search plugin, the source-management skill tells Claude to work this out from the tools it has available. Each source, such as email or chat, is connected through MCP and corresponds to a set of MCP tools. The rule is short: "If a tool prefix is available, the source is connected and searchable." For Tomás, that means that if tools carrying the prefix for his email source are among those available, email counts as connected and is searchable. The check rests on the tools that are present.